A newly appointed CTO is rolling out coding agents and is tempted to pause her team's slow work on tests and shared conventions, assuming the agents make it obsolete.

Anthropic's Boris Cherny asked Niklas Gustavsson, Spotify's Chief Architect and VP of Engineering, what he would tell CTOs and engineering leaders. In that Office Hours interview, Gustavsson's one piece of advice was not to ignore investments in foundational capabilities: test automation, verification and standardization.

He said teams need the same engineering practices they had before. In his words, "There's a new actor in your code base, but the fundamentals seem to apply equally well." He attached two conditions: the practices might look different, and this was at least the case in Spotify's environment. On his advice, the CTO would keep funding the work she meant to pause.